To narrow a set of agent events to one type, or by when they were created, a developer can apply a filter on event type or creation time. For sessions, the attribute to filter on is status. All three filters belong to the filtering and sorting options that Claude Managed Agents, Anthropic's harness for autonomous agents, added on May 6, 2026, after its beta launch.